# Code review: tracking Claude Code agent proxy credentials across rotation and deletion

This Python function keeps a dictionary of live credentials, fed by activities from the Compliance API's `GET /v1/compliance/activities`. An agent proxy credential belongs to an agent proxy profile and holds a secret that the proxy injects into requests Claude Code sessions send to approved external services.

```python
def apply(event, live):
    kind = event.get("type")
    if kind == "ccr_agent_proxy_credential_rotated":
        live[event["credential_id"]]["rotated"] = True
    elif kind == "ccr_agent_proxy_credential_deleted":
        live.pop(event["credential_id"], None)
```

**Comment 1: the rotation branch looks up the wrong key.** Rotation issues a new identifier. `credential_id` is the replacement, and the credential that was replaced appears in `previous_credential_id`. Because the replacement retains the name, profile and allowed hosts, the stored record can move to the new key.

**Comment 2: keep the repoint counts.** Everything that referenced the old credential now uses the new one. `destinations_repointed` counts the agent proxy destinations that moved, and `rules_repointed` counts the rules.

**Comment 3: keep the profile on deletion.** A deleted credential's secret material is removed and cannot be sent to any host. The event carries `profile_id` (such as `capp_01HX...`) so that it can be correlated with the profile's other audit events after the credential row is gone.

**Comment 4: do not plan to compare secrets.** Audit events include names and settings only, never secret material.

```python
def apply(event, live, history):
    kind = event.get("type")
    if kind == "ccr_agent_proxy_credential_rotated":
        record = live.pop(event["previous_credential_id"], {})
        record["repointed"] = (event["destinations_repointed"],
                               event["rules_repointed"])
        live[event["credential_id"]] = record
    elif kind == "ccr_agent_proxy_credential_deleted":
        live.pop(event["credential_id"], None)
        history.append((event["profile_id"], event["credential_id"]))
```